Ingrid, a marketing coordinator, asked Claude to sort her overloaded desktop and has been watching the progress updates scroll by. She has other work she wants Claude's help with and assumes she must wait for the cleanup to end.

She doesn't need to wait. Organizing a full desktop takes a while, so Claude Desktop lets her start another task from the sidebar and get on with the other work there while the first one runs. She doesn't have to keep switching back to check on the cleanup either: the dot or icon beside that task in the sidebar changes when it needs her attention. Ingrid does need to leave the Claude Desktop app open throughout, because Claude reaches her local files through it.